The proxy's logs, rather than the firewall, are the place to look for one particular `doctor` result on a Claude Enterprise MCP tunnel client. Find the error in those logs and match it against the list of proxy errors. Docker Compose installs add a second step: open `config/tunnel-client.yaml` and confirm that `proxy.url` reads `http://mcp-proxy:8080`. A research preview tunnel has to run release 3.0.0 or later for these steps to apply. The result that triggers them is a failed `local proxy` check.